**Q: Our script treats every `member_removed` on a Claude Code Security scan project as a lost permission. It flagged someone who can clearly still open the project. Bug?**

The script's assumption is the problem. In the `claude_code_security_scan_project_member_updated` activity from the Compliance API feed (`GET /v1/compliance/activities`), an `action` of `"member_removed"` does not always mean that access ended. A member who becomes the scan project's owner is also recorded as `"member_removed"`, and that person keeps access as the owner. The ownership change itself is recorded by a `claude_security_scan_project_ownership_transferred` entry. Before reporting a removal as lost access, have the script look for such an entry, which may show that the person became the project's owner.